A partner preparing for a negotiation wants to see how her team handled liability caps on recent vendor deals, which are filed as separate engagements. Anthropic's claude-for-legal product-legal plugin keeps each engagement in its own matter folder, and reading across folders depends on the `Cross-matter context:` flag in the practice-level CLAUDE.md, which is `off` by default.

Turning it `on` is necessary but isn't enough. According to the plugin's matter-workspace skill, a skill may then read files across matter folders only when the user explicitly asks it to. Its example request matches her need: "compare our position on liability caps across the last five vendor matters". Without such a request, the default is still to load only the active matter, the one currently selected. The partner therefore needs both the flag set to `on` and an explicit request for the cross-matter view.